Ingrid studies stellar brightness data, and her officemate Samir works in medicinal chemistry. Ingrid assumes that Claude's research add-ons are meant for wet-lab people like Samir and have nothing for an astronomer.

Claude Science, which adds tools for scientific research to Claude, comes with plugins for both of them. The **Claude Science** plugin can be used in any field of research, so it is the one that fits Ingrid's astronomy. The **Claude Science: Life sciences** plugins cover multidisciplinary fields in biology, chemistry and clinical research, which matches Samir's work. Since the general plugin isn't limited to a field, Samir can use it as well.

Each of them needs a Pro, Max, Ultra, Team or Enterprise plan, and Claude Science is in beta. On Pro, Max and Ultra, they go to claude.ai/science and select **Turn on Claude Science**.